Counting new Claude Enterprise plugins from creation events on the Compliance API Activity Feed misses the ones that Git synchronization brings in. For those, the feed shows only that a version was stored, as `claude_plugin_version_created`, with a `system_actor` as the actor. That event covers stored versions in general. Plugins that originate in an upload (Plugins API or claude.ai) or an accepted request to publish are the ones announced by `claude_plugin_created`.